**My Ruby script sends a message to a Claude Managed Agents session, then opens the stream, and the start of the agent's activity seems to be missing. Why?**

The order is backwards. A session's event stream delivers only the events that occur after it opens, so anything that happened between your send and your connection isn't on it. Open the stream first and send the user message second, a pattern called stream-first:

```ruby
stream = client.beta.sessions.events.stream_events(session.id)

client.beta.sessions.events.send_(
  session.id,
  events: [{
    type: "user.message",
    content: [{type: "text", text: "Summarize the repo README"}]
  }]
)

stream.each { |event| puts event.type }
```

When you have to reconnect mid-session, open the stream, fetch past events with `client.beta.sessions.events.list(session.id)`, and skip any live events whose IDs you've already seen.